**Q: What's actually on screen in the Replay Theater pane?**

The pane of the Replay Theater mod for Claude Code shows a single edit at a time. For that edit you see the file, the tool that made it, a count of added and removed lines, and a short diff in red and green.

Two elements show where you are in the turn. A strip of numbered cells lists every step with the current one highlighted, and the header gives the position in words such as "step 2 of 5". Three buttons, Prev, Next and Close, let you move through the steps or leave the pane. For an Edit step, the diff is between `old_string` and `new_string` rather than the whole file, and the file's line numbers aren't shown.